Posting someone else's private information without their explicit permission is off limits in Anthropic's Claude for Financial Advisors project. So are trolling, insulting or derogatory comments, personal or political attacks, harassment whether public or private, and intimidation or discrimination in any form. A catch-all adds "Other conduct that could reasonably be considered inappropriate in a professional setting." These prohibitions are listed under "Unacceptable behavior" in the Code of Conduct of the GitHub repository anthropics/claude-for-financial-advisors.